**Order of work: cloud provider first, Admin API second**

Setting up your own encryption key for Claude Platform begins outside the Admin API. You create the key in AWS KMS, Google Cloud KMS, or Azure Key Vault and keep the values that the setup steps tell you to copy. Those values then fill the `provider_config` argument of the Python SDK method `client.organization.external_keys.create()`, which identifies the existing key to Claude Platform. The resulting object is called an external key, the first product of the customer-managed encryption key (CMEK) procedure.